A volunteer at an animal shelter wants a welcome series for new donors. She has linked no email software to Claude and wonders whether the result will still be usable.

With no tools connected, the email-sequence skill in Anthropic's Marketing plugin tells Claude to deliver all email content in copy-paste-ready format. It also calls for a setup checklist that the user can follow in any email platform, with five steps:

1. Create the automation or flow.
2. Set the enrollment trigger.
3. Add each email with the specified delays.
4. Configure branching and exit conditions.
5. Set up tracking for the recommended metrics.

The volunteer can run `/email-sequence`, paste each email into whatever service the shelter uses, and work down the list. The enrollment trigger is what starts the series for a donor, and exit conditions remove people who have completed the desired action.